A warranty clerk at a bicycle distributor handles claims that arrive as tickets in RT (Request Tracker). The text of a claim often says little more than "see attached", and the useful part is the file that the shop sent along. She wants to know whether connecting Claude to the ticket system reaches those files or stops at the ticket text.

The RT (Request Tracker) MCP server, listed as a plugin in the Claude marketplace, includes three tools for attachments, the files that come with a ticket:

```
get_ticket_attachments
get_attachment
save_attachment
```

They sit in the same tool list as `search_tickets` and `get_ticket`, so one plugin covers both the claim tickets and their attachments. The server connects Claude to a live RT instance via the REST2 API, which in her case is the distributor's own ticket system.